Viktor started a security check of his company's internal API and planned to read design documents while it ran. Instead he keeps returning to the terminal, because Claude Code stops and asks for permission at step after step.

The Claude Security plugin, which runs a multi-agent vulnerability scan inside a Claude Code session, works best in auto mode. Auto mode is the Claude Code mode that lets the scan proceed without a permission prompt at each step.

Next time, Viktor puts his session in auto mode, runs `/claude-security`, picks **Scan codebase**, and confirms the run. He still has to leave Claude Code open until the scan completes, which may take a while and use a significant number of tokens. Any patches he requests afterward aren't applied automatically; he reads them and applies them himself with `git apply`.